**Five misconceptions about Claude API savings estimates**

In a Claude API cost review, each lever (a change that cuts spend) gets a savings ceiling, an upper bound on what it could save. The ceilings are then ranked into a shortlist. These beliefs about that list are wrong.

*"The estimate is what we will save."* A number computed before any change exists for planning. The result is whatever validation measures later, with one change applied at a time on the project's own workload.

*"A per-model breakdown is enough to size batch processing."* Grouping by model conceals which requests already run as batches. Group the usage data by `service_tier` to see that split.

*"Caching a document and deleting it are two savings."* Both levers claim the same tokens. A document inlined in the prompt is either re-billed at the cache-read rate or gone from the bill, so the two ceilings are mutually exclusive and cannot be summed at full value.

*"The top-ranked lever is applied first."* Rank reflects the size of the ceiling, backed by profile evidence for each figure. The sequence of work is fixed separately: free wins such as prompt caching come first, and tradeoffs such as effort and model choice come last. The list should be labeled to make this clear.

*"A good review finds many things to change."* On any one workload, most levers fail to earn a place. A lever is cut when its ceiling is a small fraction of the bill, or when the saving would not cover the paid runs and effort of validating it. For a small bill, an empty shortlist reported as "nothing here is worth changing" counts as a success.